**Renaming a session or adjusting its budget later: does that fall under the limits on changing agent config?**

It doesn't. A Claude Managed Agents session has agent-configuration fields (`model`, `system`, `tools`, `mcp_servers`, `skills`), and of those only `tools` and `mcp_servers` can change after the session is created. That restriction covers the agent configuration alone.

The session's `title`, `metadata` and `budget` stand apart from those fields and have their own session-update paths. So a session's fixed `model` or `system` tells you nothing about its title, metadata or budget. If you touch the budget, note that its amount is in cents: "500" is $5.